**Q: Our CDN issues a fresh token for each download link, so an image from turn 1 has a different URL on turn 9. My diff tool marks it red. Real problem?**

It's a false alarm, provided the file is the same. On the Claude API, a replayed `thinking` block must pass the preserved-thinking prefix check, which verifies that the earlier conversation is unchanged. A URL for an image or document that has been rotated or re-signed passes as long as it serves the same bytes as before. Leave those lines out of your findings. What you should confirm is the content behind the link: the allowance depends on identical bytes, so a link that now returns a replaced or regenerated file isn't covered.